Reviewing a pull request for a bicycle-parts marketplace, a lead engineer finds a note beside the line that sets the model and token limit: "turn on the beta here, once per listing?" The Java job writes compatibility blurbs in bulk through the Message Batches API, which processes many Messages API requests asynchronously.

That inner builder, `BatchCreateParams.Request.Params`, describes a single request through methods such as `.model()`, `.maxTokens()` and `.addUserMessage()`. The Claude Java SDK expects the beta name one level up: `.addBeta(...)` goes on the outer `BatchCreateParams` builder, the one that collects the requests with `.addRequest(...)`.

```java
BatchCreateParams params = BatchCreateParams.builder()
    .addBeta(betaName)          // outer builder
    .addRequest(chainringRequest)
    .addRequest(cassetteRequest)
    .build();

client.beta().messages().batches().create(params);
```

`betaName` stands for the beta's string. Since this batch uses a beta feature, `BatchCreateParams` is imported from `com.anthropic.models.beta.messages.batches` and submitted through `client.beta().messages().batches()`.